The `name` field is one of two required strings in the YAML frontmatter of `SKILL.md`, the instruction file of a custom skill for Claude. It accepts lowercase letters, numbers, and hyphens only, and it can run to at most 64 characters. Its value must also match the name of the directory that holds the skill, so a skill stored in `brand-guidelines/` declares this:

```markdown
---
name: brand-guidelines
description: Apply Acme Corp brand guidelines to presentations and documents, including official colors, fonts, and logo usage.
---
```